Tomasz maintains an MCP server for an invoicing tool and wants it listed where Claude users can find it. The company's DNS is run by another department with a long ticket queue, so he has postponed the submission until he can add a record or host a file proving that the company owns its domain.

He can stop waiting. Anthropic's Connectors Directory, the catalog of MCP servers (connectors) for Claude products, doesn't ask for domain-ownership proof, neither through DNS nor through `.well-known`. That requirement belongs only to the open MCP Registry, which is separate from Anthropic's directory. Tomasz still reviews the submission guidelines and meets the security and compatibility standards, then submits at claude.ai/directory/manage. Anyone on a paid Claude plan can submit; on Team and Enterprise plans an Owner does it.